`allowed_hosts` in `networking` on a Claude Managed Agents (beta) vault credential decides which requests use the secret. It does not decide which requests are permitted. The agent can reach a domain only if the environment level allows it as well. For a secret-substituted request to succeed, the credential and the environment must each include the domain, either through `unrestricted` networking or by naming it explicitly in `allowed_hosts`.